**I control `excludedCommands` in managed settings, so only the commands I list can skip the sandbox, correct? And what can they reach?**

Not quite. In Claude Code, developers can add their own entries to `excludedCommands` on top of the ones you put in managed settings. A command that matches an entry can run outside Bash sandboxing no matter who wrote that entry, you or the developer. As for reach, such a command can get to the same files, credentials, and hosts that the developer can, beyond the limits your sandboxing policy places on Claude's shell commands. Your managed list is therefore only part of what may be excluded on a given computer, because that developer's additions count too.